Plain JSON is one way to configure an agent's MCP server entry to send its signed identity token in self-hosted Claude Managed Agents. Extra fields are the other, and the Python, TypeScript, Go, Java, PHP and Ruby SDK pages show how to send them. Where a page demonstrates extra fields only at the top level of a request, send the entire `mcp_servers` list as the extra field and put the token field in its entry. These workarounds exist because the SDK doesn't have `auth` or `agent_token_header`.